To skip partial and streaming live transcription messages, the captions example in the Zoom plugin (Windows Meeting SDK, `anthropics/knowledge-work-plugins` repository) acts only on finished ones. Each of its two message handlers, `onLiveTranscriptionMsgInfoReceived` and `onOriginalLanguageMsgReceived`, asks the message for its operation type first and reads the content only when the answer equals `SDK_LiveTranscription_OperationType_Complete`. In the first handler the test goes through a local variable:

```cpp
SDKLiveTranscriptionOperationType opType = messageInfo->GetMessageOperationType();
if (opType == SDK_LiveTranscription_OperationType_Complete) {
    const zchar_t* content = messageInfo->GetMessageContent();
    unsigned int speakerId = messageInfo->GetSpeakerID();
}
```